**Q: I thought a Claude Code worktree would be a copy of my project folder with everything ready to run. But the dependencies aren't installed and my `.env` is missing. Is something broken?**

Nothing is broken. A worktree is a fresh checkout, so its development environment has to be initialized. You have two ways to do that: ask Claude to install the dependencies, or go to the worktree directory under `.claude/worktrees/` and run your project's setup yourself.

For gitignored files such as `.env`, Claude Code offers the `.worktreeinclude` file. Add one to have those files carried into every new worktree automatically.